Three options face a party who conveys GPL-covered software while knowingly relying on a patent license and while its source code, the Corresponding Source, cannot be copied by anyone free of charge under the License from a public network server or other readily accessible means. The party can cause that code to become available in this way, deprive itself of the patent license's benefit for the particular work, or extend the patent license to downstream recipients consistently with the License. One of them is required by section 11 of the GNU General Public License v3.0, included in the anthropics/skills THIRD_PARTY_NOTICES.md for FFmpeg 7.0.2.